**Clearing out abandoned sessions to unblock a demo**

Minutes before demonstrating a real-estate listing writer, a developer sees her agent's tool call hang. Leftover test sessions occupy all 10 workers in her self-hosted Claude Managed Agents Docker Compose stack, where each worker runs one session's sandbox container at a time.

Archiving unused sessions frees workers. In her Compose terminal, she prints the session ID behind each container:

```bash
docker ps --filter label=cma-server.sandbox --format '{{.Label "cma-server.session"}}'
```

The waiting session has no container yet, so it isn't listed. In the terminal where the `ant` CLI points at her server, she presses Ctrl+C to leave the chat and archives each listed session that she doesn't use:

```bash
ant beta:sessions archive --session-id <session-id>
```

She reconnects, with `SESSION_ID` holding the waiting session's ID:

```bash
ant beta:sessions connect "$SESSION_ID"
```

The tool call finishes when a worker takes that session.